`VideoSDK-Web-Telehealth` is an official Zoom repository that serves as a telehealth starter kit for the Zoom Video SDK. Another repository in the same Video SDK group, `videosdk-s3-cloud-recordings`, automatically uploads recordings to S3. The Zoom plugin in Anthropic's knowledge-work-plugins repository lists both among Zoom's official samples, recording 11 stars for the telehealth kit and 8 stars for the S3 upload sample.